# Decision guide: where to look when observing a self-hosted Managed Agents sandbox

With a `self_hosted` environment in Claude Managed Agents, tools run in your container under a worker process, so operational information is spread over several places. Pick the place by the question.

**"Which tools ran for this work item?"** Use OpenTelemetry traces from the worker. The Claude API produces no tool spans for tools that your sandbox runs. The SDK environment worker, in Python, TypeScript or Go, creates them in its own process and groups them under one `anthropic.environment.work` span for each work item (a claimed unit of queued work). Two conditions must hold first: a tracer provider is registered in the worker's process, and the sandbox can reach your tracing backend.

**"What state is the queue in?"** Ask the control plane. Any of these works:

| Interface | Call |
|---|---|
| SDK | `client.beta.environments.work.stats(environment_id)` |
| REST | `GET /v1/environments/{id}/work/stats` |
| CLI | `ant beta:environments:work stats` |

The reply has `type` set to `"work_queue_stats"` and four further fields: `depth`, `pending`, `oldest_queued_at` and `workers_polling`. The request authenticates with `x-api-key` and carries the `managed-agents-2026-04-01` beta header.

**"Why didn't a memory store mount or sync?"** Read the worker's log. Memory stores are copied into the sandbox and synced in the background by the SDK worker, and failures in either step are logged without being reported to the session. Searching session events for the cause will turn up nothing.